**I'd like to cap my copy of Field monitor at ten dollars, so I'll put `amount: "10"`. Correct?**

That value would mean ten cents. A Claude Managed Agents budget amount is expressed in cents, so ten dollars is `"1000"`. For comparison, the Field monitor deployment caps spending at $5 with this block:

```yaml
budget:
  type: limit
  max_list_cost:
    currency: USD
    amount: "500"
```

The `budget` has `type: limit`, and `max_list_cost` holds the `currency`, `USD`, and the `amount`. The template writes the amount as a quoted string. For your ten-dollar cap, keep the structure as shown and change only the last line to `amount: "1000"`.